The Compliance API message "Captured content is temporarily unavailable. Try again shortly." has a persistent cause in organizations that use customer-managed encryption keys. The local session messages endpoint, `GET /v1/compliance/apps/sessions/local/{session_id}/messages`, returns this 503 for every page holding content that the organization's key cannot decrypt. That happens, for example, when the key was disabled, revoked or destroyed, or when it cannot be reached. Despite the wording about trying again shortly, the error continues for as long as the key stays unusable.